Delegation between Claude models saves money only when there is plenty to delegate. The qualifying workload splits into many pieces that do not depend on one another, and ideally it overflows a single context window. Without that shape, a team pays extra for planning, handing work over and merging results. Anthropic measured cases of dependent-chain work and of work small enough for one context, and each time the coordinating model won when it worked solo at reduced effort. The architecture that these conditions govern, a frontier planner directing cheaper workers, is called the orchestrator.